**Q: Is `metrics_md` where I list things like latency and token counts for the hillclimb report?**

No, `metrics_md` has a different purpose. In the hillclimb `state.json` of the Claude API skill's eval report, it's an optional top-level string that holds a free-text grading rubric in markdown. Runtime fields are chosen with the optional `perf_fields` array (`PerfField[]`), where each entry has an `id` plus an optional `label` and `unit`:

```json
{
  "metrics_md": "Full credit when the answer names the correct city.",
  "perf_fields": [{ "id": "latency_s" }, { "id": "out_tokens" }]
}
```

This fragment omits the required arrays. Without `perf_fields`, the renderer falls back to its default set: `cost_usd`, `in_tokens`, `out_tokens`, `web_searches`, `tool_calls` and `latency_s`.